# How to debug a failed setup script in a Claude Code cloud environment

A setup script prepares the cloud VM after Claude Code clones your repository for a cloud session. When it fails, it has exited with a non-zero status. The session then either didn't start, or it started but lacks whatever the script couldn't install. In the second case you can continue working in that session.

**1. Find the failing command.** Put `set -x` on the first line of the script.

```bash
set -x
./scripts/install-deps.sh
./scripts/warm-docs.sh || true
```

**2. Compare the failure with the common causes.**

* *A package install couldn't reach its registry.* The environment's network access level decides what the session can reach. **Limited** with **Allow package managers** checked covers most package managers. **None** blocks their public registries.
* *A file or path is missing.* The repository is cloned fresh for every session, so something that exists on your laptop may not exist in the clone.
* *A command needs different syntax.* An invocation that works on your machine can need a different form on Ubuntu.

**3. Protect the script from optional steps.** Append `|| true` to any non-critical command, as with `warm-docs.sh` above, so that its failure doesn't fail the whole script.

**4. Run the script again.** Once the cause is fixed, start a new session. There is one exception: when the thing that failed to start was a run of a cloud scheduled task, open the task's detail page and click **Run now** rather than starting a new session.